**The `user.tool_confirmation` event on Amazon Bedrock**

`user.tool_confirmation` approves or denies a pending tool execution in a Managed Agents session on Amazon Bedrock (beta). `result` is `allow` or `deny`, and the optional `deny_message` gives context for a denial. `tool_use_id` is the id of the event being answered: an `agent.tool_use`, `agent.mcp_tool_use` or `agent.custom_tool_use` event whose `evaluated_permission` is `ask`. A stored denial looks like this:

```json
{
  "type": "user.tool_confirmation",
  "id": "sevt_01ABCDEFGHJKLMNPQRSTUVWX",
  "result": "deny",
  "sent_by": null,
  "tool_use_id": "sevt_01abcdefghijkmnopqrstuvw",
  "deny_message": "Work in the test directory instead."
}
```